**Q: I'm new to MCP. When my server asks the client to generate text, how do I stop the reply from running on forever? And if I ask for 1000 tokens, am I guaranteed that allowance?**

Set `maxTokens`. It is a required number in the params of the Model Context Protocol's `sampling/createMessage` request, so you can't leave it out. It gives the requested maximum number of tokens to sample, and its purpose is to prevent runaway completions.

```json
"maxTokens": 1000
```

You aren't guaranteed the full amount. The value is a requested ceiling, and the client MAY choose to sample fewer tokens than you asked for. Your server should cope with shorter output. Keep in mind that sampling is deprecated as of protocol version 2026-07-28 (SEP-2577), remaining in the specification for at least twelve months.